A backend developer runs a research assistant on Claude Managed Agents through Amazon Bedrock. One session has collected several lines of work over the afternoon. She keeps a spreadsheet column marked "done" for the ones she has finished with, and she wants to put one of them away through the API itself.

The fitting call is Archive Session Thread, a beta Managed Agents endpoint on Amazon Bedrock. A thread is one execution thread inside a session, and this endpoint archives a single thread, named in the URL:

```
POST /anthropic/v1/sessions/{session_id}/threads/{thread_id}/archive
```

The method is POST, the path begins with `/anthropic/v1`, and it ends in `/archive`. She fills in the session's ID and the thread's ID and sends one request for each thread she wants archived. The response is the session thread object.